**Where are my Safety Cases in Google Cloud Storage?**

*We use GCS for Enterprise Frontier Safeguards. I listed `review-cases/` at the top of the bucket, like a colleague on S3 does, but is that even the right path? I also want alerts.*

It's one level deeper. In a Google Cloud Storage Case bucket set up with the Terraform file from the Claude Console, each path begins with a folder named after your Anthropic organization ID. For Enterprise Frontier Safeguards (beta), the two locations to watch are:

```
<organization ID>/review-cases/
<organization ID>/review-notices/
```

The first holds Safety Case files and the second holds Safety Notice files. To get alerts, list both on a schedule with the JSON API's `Objects: list` method and raise an alert for every new object.